A `409 plugin_name_taken` gets its ordinary handling, even on a resent Create a plugin request, in three situations. In the first, the response carries no `details.plugin_id`. In the second, the plugin with that ID is not yours. In the third, its `created_at` is earlier than your first attempt, after allowing for clock difference. In any of these, do not go on with the plugin. Follow the `plugin_name_taken` entry in the error responses of the Claude Platform Plugins API.